`scripts/smoke_chat.py` in anthropics/commerce-agents runs the sample conversations listed in the README of the ACME Travel example. With `--vertical travel` it runs the three storefront turns. Adding `--merchant` runs the five portal turns instead, and the last two of those follow the approval of a staged rate change.

```bash
scripts/smoke_chat.py --vertical travel
scripts/smoke_chat.py --vertical travel --merchant
```